`/twg-setup` is the setup command of Atlassian Teamwork Graph CLI, a Claude marketplace plugin for coding agents like Claude Code. The user runs it after installing the plugin, and it connects and authenticates with the user's Atlassian account:

```
/twg-setup
```

Once that step is done, the plugin's listing suggests trying prompts such as "What are my open Jira issues?"